**Max Agent Skills per Claude API request? And what if one job function outgrows it?**

The maximum is 20 Agent Skills for each request. When a role requires more than a single request supports, there are two options to consider. You can consolidate narrow Skills into broader ones, merging only when the combined Skill's evaluations confirm performance equivalent to the Skills it replaces. Or you can route requests to different Skill sets based on task type. For an engineering role, for instance, your application could send code review tasks with one set of Skills and incident response tasks with another, so that each request stays at or under 20.